Shoppers using a hardware store's paint calculator can correct their room measurements, and the app overwrites the original message before calling Claude Sonnet 5.5. Every request succeeds, so the developer considers the overwrite free.

It isn't. Overwriting an earlier message fails the Claude API's prefix check, which compares `system`, `tools`, and earlier messages with what each thinking block's signature recorded. On Claude Fable 5.1, Claude Opus 5.5, Claude Sonnet 5.5, and Claude Haiku 5.5, with `prefix_mismatch_behavior` unset, a failure can produce a 400 error or no error.

The no-error case carries two costs. The failing thinking blocks reach the model like any other input, and they are billed. Claude Sonnet 5.5 also works from reasoning about content that has since changed, here the old wall dimensions. Sending corrected measurements as a new final message, with the original left intact, keeps the existing thinking valid.